**`autoCreate` action for Zoom user creation**

`autoCreate` is one of four actions for Zoom's `POST /users` call, alongside `create`, `custCreate` and `ssoCreate`. It creates a pre-activated user, so activation is immediate. The Zoom plugin's "User and Meeting Creation Chain" guide (anthropics/knowledge-work-plugins repository) recommends it for automation as the first of its best practices, on the grounds that it avoids waiting for email activation.